To keep replies brief, a bakery's production-scheduling agent caps output tightly. Now and then a reply ends partway through a tool call, and the next request fails with a 404 although the reply's ID is seconds old.

The agent uses message threads, the Claude API beta (header `message-threads-2026-08-12`) that stores a conversation under each response `id` so later requests send only new messages. A delivered response isn't always a stored one. One that ends in a tool call cut off by `max_tokens` is served but never saved, so continuing from its `id` returns `thread_not_found`. An expired thread gives the identical error, and so does a previous response written by a fallback model under server-side fallback on the Claude API.

Recovery is a new create request with the full conversation, `system` and `tools`. `max_tokens` may change from turn to turn.